**We rolled out Claude Code policy through MDM, so our developers' cloud sessions are covered too, correct?**

Not if those sessions run in Anthropic-hosted environments. Endpoint-managed settings, meaning Claude Code settings deployed to devices through MDM profiles, OS policies or managed settings files, don't reach cloud sessions there. An organization whose developers run cloud sessions should also configure server-managed settings, which are delivered from Anthropic's servers and are available on Claude for Teams and Claude for Enterprise plans.

Self-hosted environments behave differently. Sessions in a self-hosted environment also read the managed settings file in the runner image, and Claude Code's settings precedence rules determine when that file applies.